Marcus manages a small product team and has never written a line of server code. His engineers want to adopt MCP, the Model Context Protocol, and he would like an orientation before the planning meeting. He has no need for the hands-on material yet.

The opening part of the Claude Academy course "Introduction to Model Context Protocol" is the place for him to begin. That part is titled "Introduction", and it contains exactly two lessons. The first is "Introducing MCP" and the second is "MCP clients".

Marcus can open the course in Claude Academy, take "Introducing MCP", and then continue to "MCP clients". At that point he has finished the Introduction part. The next part in the outline is "Hands-on with MCP servers", which he can leave for later or point his engineers toward.